**`claude doctor` sandbox warnings on macOS and Linux**

`claude doctor` received two new warnings in Claude Code 2.1.353 (December 18, 2026), both on macOS and Linux. One flagged Windows-style sandbox paths in your own settings. The other flagged a managed `sandbox.enabled: false` that turns off the sandbox setting you made yourself. Running the command displays whichever warnings apply:

```bash
claude doctor
```